**Example response fields of Get File Metadata**

Get File Metadata, the Claude API's beta endpoint at `GET /v1/files/{file_id}`, has an example 200 response with nine top-level fields: `id`, `created_at`, `filename`, `mime_type`, `size_bytes`, `type`, `downloadable`, `expires_at` and `scope`. The example describes a PDF named `document.pdf`, with `size_bytes` as a number and `downloadable` as a boolean.

```json
{
  "id": "file_011CNha8iCJcU1wXNR6q4V8w",
  "created_at": "2025-04-15T18:37:24.100435Z",
  "filename": "document.pdf",
  "mime_type": "application/pdf",
  "size_bytes": 102400,
  "type": "file",
  "downloadable": false,
  "expires_at": "2025-05-15T18:37:24.100435Z",
  "scope": {
    "id": "id",
    "type": "session"
  }
}
```